A score of 98-99% on Inter-rater Reliability, abbreviated IRR, is the data quality figure that Anthropic reports for one customer's clinical data abstraction, meaning the extraction of registry answers from medical documentation. Anthropic's case study presents it as the gold standard for data quality in the healthcare industry. The customer is Carta Healthcare, which runs this work on its Claude-powered Lighthouse platform, where Claude Haiku 3.5 and Claude Sonnet 4 handled the extraction phase.